`/pre-meeting`, a skill in Anthropic's Claude for Financial Advisors plugin, restricts what enters and leaves its prep document. Outside content comes only from a connected, vetted provider, never from a web search Claude chose to run or from memory. No client data goes to the research platform: a query is the topic alone. A research finding never fills a missing household, portfolio, plan or meeting fact, and it never becomes a recommendation.